Amazon Bedrock (`bedrock-runtime`) lists six models for per-message effort, all in beta: Claude Fable 5.2, Claude Mythos 5.2, Claude Fable 5.1, Claude Opus 5.6, Claude Opus 5.5 and Claude Sonnet 5.6. With per-message effort, a `role: "system"` message carrying `output_config.effort` sets a new effort level for later turns of a conversation while the request's top-level value stays as it was.